**Our services use the Anthropic SDK in several languages, and I'm standardizing error logs. Is the request ID called the same thing on every SDK's error object?**

No, the name follows each language. When the Claude API returns an error response, the request ID (the unique identifier for that call) is on the SDK error under these names:

| SDK | Name on the error |
| --- | --- |
| Python, Ruby | `request_id` |
| TypeScript | `requestID` |
| C#, Go | `RequestID` |
| Java | `requestId()` |
| PHP | `getRequestID()` |
| Rust | `request_id()` |

Watch the capitalization: Java ends in `Id`, while TypeScript, C#, Go, and PHP use `ID`. In Go, where error responses become `*anthropic.Error`, it looks like this:

```go
var apierr *anthropic.Error
if errors.As(err, &apierr) {
	fmt.Println(apierr.RequestID)
}
```